"The state + quote is the signal" is Anthropic's reasoning for leaving one kind of column out of the workbook that the tabular-review skill builds. A confidence percentage, by this reasoning, carries no information, so Claude is instructed not to add a column for it. The rule appears among the things not to do in the corporate-legal plugin's Excel Output Spec.